The reference custom tool loop is the sturdier of two Python client patterns for answering custom tool calls in Claude Managed Agents. It covers every gap left by the simple streaming loop, which is a single pass over `client.beta.sessions.events.stream(session.id)`. Those gaps are dropped streams, restarts, tool errors, failed sends, and interrupts that close a call before its tool starts.